**Q: I'm restructuring the loop in my Claude API agent to make it quicker. Worst case it just stays the same speed, I figure?**

The worst case is a slower agent. A change to an agent's loop can move the task's time in either direction, shortening it or lengthening it. That two-way risk is one reason no latency lever on the Claude API is treated as free.

Judge the new loop on the whole task, meaning every call plus everything between the calls. Time the old and new loops side by side, on the same tasks and from the same client. Call the change a win only when the measurement shows the wait fell and your eval shows quality held.